Resumable Messages, a beta feature of the Claude API, has a billing rule for refusals on a resuming request. The incomplete block is the content block left unfinished when the turn paused. If the refusal comes after the API has begun to replay that block, the developer pays for the request's input and for any new output. The rates are those for a refusal partway through the response, whatever the refusal category.